So that a regulator can rebuild any insurance decision from start to finish, each step is logged with the decider, the basis and the moment, for people and agents alike. Agents powered by Claude stay within fixed authority levels, while decisions of material, legal or financial weight pass through checkpoints that humans own. Anthropic's case study describes this governance as the way DXC Technology's Assure platform operates.